Debug output from a container orchestrator for self-hosted Claude Managed Agents has to omit one value: the session-scoped credential that comes with each work item. The worker inside a per-session container relies on this credential, and memory store access depends on it as well. It should reach just the sandbox assigned to that session and no other. On the polled item the credential is `work.secret`, and inside the container it is the environment variable `ANTHROPIC_WORK_SECRET`.